"Why did Claude forget that?" is the question one of Claude's ten ideas for Claude Code mods set out to answer at a glance, with a forecast of context use above the prompt. That idea and two others were chosen by number in a short prompt reading "implement 1,2,7. give me zips for them. test them in claude code and get me screenshots of what they look like when used". Since the work happened in an internal workspace, no build transcript was published. The resulting mod is Token Weather, in the anthropics/claude-code-playground repository.